**Settings > Developer servers: what Claude Desktop sends to the SSH host**

A local MCP server that a user adds under **Settings > Developer** in Claude Desktop runs on the host in an SSH remote session. Claude Desktop sends the host the server's command, its arguments, and a filtered set of its environment variables. Only variables whose names start with `MCP_`, or that match one of a few fixed logging and runtime names such as `DEBUG` and `NODE_ENV`, are included. As a result, a secret placed in an argument or in an `MCP_` variable reaches the host.